Undocumented properties can travel in both directions between a Ruby program and the Claude API. Incoming ones are read from the response object with a symbol in brackets. Outgoing ones can be attached to a request for any endpoint, provided the data is trusted, because they override any documented parameter sharing their name. For the request body, the Anthropic Ruby SDK's option is `extra_body` in `request_options:`.

```ruby
anthropic = Anthropic::Client.new
value = "example"
message = anthropic.messages.create(
  max_tokens: 1024,
  messages: [{role: "user", content: "Summarize Ruby in one line"}],
  model: :"claude-opus-5-6",
  request_options: {extra_body: {my_body_parameter: value}}
)
message[:my_undocumented_property]
```